**Python, Managed Agents, session resources. Full method list, please.**

Five methods cover session resources in Claude Managed Agents (beta), all under the `beta` namespace:

```
client.beta.sessions.resources.add
client.beta.sessions.resources.retrieve
client.beta.sessions.resources.update
client.beta.sessions.resources.list
client.beta.sessions.resources.delete
```

TypeScript uses identical names. The first one is the easiest to get wrong: agents, sessions and environments are made with `create`, but attaching a resource to a session is `add`, not `create`. It maps to AddResource, `POST /v1/sessions/{session_id}/resources`, and attaches a `file` or `github_repository` resource. Two limits apply to it. A `memory_store` resource attaches only at session creation, and self-hosted environments reject `file` and `github_repository`. The SDK sets the `managed-agents-2026-04-01` beta header on these calls.